**Q: How does the Zoom plugin's example code cope when looking up a meeting fails, say with a bad ID or a stale token?**

The sample `getMeetingDetails` function, from the "Meeting Details with Event Subscription" guide in the partner-built Zoom plugin (`anthropics/knowledge-work-plugins`), gives two HTTP statuses from the Zoom meetings endpoint their own messages. A 404 is treated as the meeting not being found, and a 401 as an invalid or expired access token. Any other error is rethrown unchanged:

```javascript
} catch (error) {
  if (error.response?.status === 404) {
    throw new Error(`Meeting ${meetingId} not found`);
  }
  if (error.response?.status === 401) {
    throw new Error('Invalid or expired access token');
  }
  throw error;
}
```